Turning an undocumented response property of uncertain type into a single Java result, such as a label for a log line, is a job for the visitor pattern in the Anthropic Java SDK. The code writes one override for each JSON type it expects, and the chosen override's return value becomes the result. Other types throw unless `visitDefault` is overridden. The entry point on `com.anthropic.core.JsonValue` is `accept`, given a `JsonValue.Visitor`.

```java
// extra is a JsonValue from a response's _additionalProperties() map
String label = extra.accept(new JsonValue.Visitor<>() {
    @Override
    public String visitNull() {
        return "null";
    }

    @Override
    public String visitBoolean(boolean value) {
        return "boolean " + value;
    }

    @Override
    public String visitNumber(Number value) {
        return "number " + value;
    }
});
```